A developer at an architecture firm builds a dashboard that shows how Claude is configured in each project's Slack channel. The dashboard fills its rows from the object returned by each update. Settings made for the whole workspace never show up, and the developer suspects that they were lost.

They weren't. In the Claude Tag API (beta, Claude Enterprise organizations only), a channel inherits settings from its workspace and the organization's Slack defaults. An update responds with the channel and the settings stored on it, and inherited ones are left out.

```python
client = anthropic.Anthropic()

channel = client.beta.organization.claude_tag.slack_channels.update(
    "slch_011CZkZmRt4vNq8sHbYw2KdX",
    settings={"enabled": False},
)

print(channel.settings.enabled)
```

After this Python SDK call, `channel.settings` reflects what the channel itself stores. The dashboard should label those rows as the channel's own values, because they don't include what it inherits.